The CodeControl skills of the LaunchDarkly plugin for Claude include feature flag cleanup. Claude audits a project for flags that are stale or fully launched, and it removes finished flags from the code. The plugin's marketplace listing says that LaunchDarkly is used as the source of truth during this work so that production behavior doesn't change.